If Claude asks you to run `/add-dir` because a `Read`, `Grep`, `Glob` or `LSP` call on an outside path was denied, even in `bypassPermissions` mode, Claude Code is confining the file tools to the working directories. The setting behind this is `permissions.blockReadsOutsideWorkingDirectories`, available in Claude Code v2.1.257 or later, and no permission mode is exempt from it. The refusal concerns Claude's file tools; Claude Code handles shell commands that read such paths differently.